**What triggers `user_profile.program_status_updated`? Approvals only?**

More than approvals. This webhook event says that a customer's Enterprise Frontier Safeguards (EFS) status might have changed. Anthropic sends it in situations such as these:

- Anthropic approves the customer.
- Anthropic withdraws approval.
- One of the customer's EFS features becomes `inactive`.
- Your platform has ended EFS for the customer.

These are examples, not a complete list. Since the same event type covers both gaining and losing access, a handler shouldn't treat its arrival as an approval. It only signals a possible change, so retrieve the customer's user profile with `GET /v1/user_profiles/{id}` and read `programs.efs` to learn the current state.